Linked billing, the beta feature that connects a Claude Console organization to a third-party app for direct payment to Anthropic, has two prerequisites. The organization must be billed directly by Anthropic, and the person approving the connection must have the Admin or Billing role. Anyone without one of those roles should pass the request to someone who has one. A person with no Claude account or Claude Console organization can create them for free during linking, and should add credits before the app makes requests.